**Code review: handling the response after deleting a Bedrock session**

A pull request added a cleanup job that calls Delete Session (Amazon Bedrock), the Claude API beta endpoint for removing a Managed Agents session. After each call, the job logged the response's `id` field as the name of the session it had removed. The author attached a sample response to show that the log line worked:

```json
{
  "id": "sesn_011CZkZAtmR3yMPDzynEDxu7",
  "session_id": "sesn_011CZkZAtmR3yMPDzynEDxu7",
  "type": "session_deleted"
}
```

**Reviewer, first comment:** The log output is correct for this HTTP 200 body, since `id` and `session_id` both contain `sesn_011CZkZAtmR3yMPDzynEDxu7`. The job still reads the wrong field. On the `BetaManagedAgentsDeletedSession` object that this endpoint returns, `id` is marked deprecated and `session_id` is its replacement. Please switch the log line to `session_id`, the string that holds the ID of the deleted session.

**Reviewer, second comment:** The log message says "session archived". That wording is misleading. The `BetaManagedAgentsDeletedSession` object confirms that the session has been permanently deleted, so the message should say "deleted".

**Reviewer, third comment:** The job treats any parsed JSON as success. The confirmation object has a `type` field whose value is `"session_deleted"`, and checking for that value would let the job record a deletion only when it has received the confirmation.

**Author's reply:** All three are changed. The job now reads `session_id`, checks that `type` equals `"session_deleted"`, and logs the session as deleted.